**Q: What decides which tax jurisdiction my Claude subscription falls under?**

Your billing address does. On a paid Claude account, the billing address determines the tax jurisdiction. The address matters at signup as well: for Pro, Max, and Ultra subscriptions, the optional Tax or VAT ID field appears only if the address you enter is eligible for tax purposes. Keep timing in mind if you change any billing details, since updates apply only to future billing cycles and previously completed invoices cannot be updated retroactively.